**Someone on my team attached the wrong file to a live session. How do I take it off again? Claude Managed Agents, PHP.**

Detach it with `delete` on the session resources client. The Claude PHP SDK needs two IDs for this call, and it takes them in different ways. The resource ID is the positional argument, and the session ID follows as the named argument `sessionID:`.

```php
$client->beta->sessions->resources->delete($resource->id, sessionID: $session->id);
```

In this snippet `$resource` is the object that `$client->beta->sessions->resources->add()` returned when the file was attached, and its ID has the `sesrsc_` prefix. Watch the order, since `add` and `list` put the session ID first and `delete` does not. If nobody saved the resource ID, `$client->beta->sessions->resources->list($session->id)` shows the session's resources.